The Client ID and Client Secret are the two credentials needed by both Zoom Team Chat integration types, the user-level Team Chat API and the bot-level Chatbot API. Each is found in the app's page in the Zoom Marketplace, under App Credentials → Development. The `build-zoom-team-chat-app` skill in the Zoom plugin of Anthropic's knowledge-work-plugins repository marks both as used by "Both APIs".